**The `workflow` scope warning in `/web-setup`**

The `workflow` scope is a scope on your GitHub CLI token, and Claude Code's `/web-setup` command, which connects GitHub for cloud sessions, can warn that it is absent. You can continue past the warning. GitHub can, however, reject some pushes made with that token, such as pushes that change GitHub Actions workflow files. Add the scope in your shell:

```bash
gh auth refresh -s workflow
```

Then run `/web-setup` again in the Claude Code CLI.